Consider an automated job that approves a Claude Enterprise member's request for a higher spend limit and then sends that member a message of its own about the outcome. Because the job already handles telling the requester, its Spend Limits API call should include a flag for that case, whether the decision is an approval or a denial. With the Python SDK, an approval looks like this:

```python
client = anthropic.Anthropic()

increase_request = client.beta.organization.spend_limits.increase_requests.approve(
    "slir_01AbCdEfGhIjKlMnOpQrSt", amount="75000", suppress_notification=True
)
```

The flag is `suppress_notification`, set to true.